**Our stored API responses are bloated with search blocks nobody reads**

*We archive every Messages API response from a Claude research agent. Most of the bytes are nested web search results. Is there a setting for this, and does it change what we're billed in tokens?*

The setting is `response_inclusion`, available on `web_search_20260318` and later. It defaults to `"full"`, which is why your archive holds everything. With `"excluded"`, the API leaves out each nested `server_tool_use` block and its matching search result block when a completed code execution call in the same response has already consumed that result.

Your archive shrinks, but token usage stays the same, since Claude reads the code's output rather than those blocks. Direct searches and paused code execution calls still come back in full.